**Q: "No connectors available" in the Claude add-in for Word, but the console lists Web search and GitHub. Bug?**

It's expected. Claude for Microsoft 365 doesn't use the built-in "Microsoft 365", "Web search", and "GitHub" MCP servers. When the add-in can use no server at all, its "Connectors" menu either says "No connectors available" or is missing. Members never see a server that the add-in doesn't use, and neither the add-in nor the Enterprise Admin Console gives a reason. If your organization has other servers under "Managed MCP servers", an admin should check whether their settings meet the add-in's conditions. Any tool rule, for example, removes a server.